Grace, a risk manager, is listing safeguards for an internal agent. Her draft includes "a human must approve each shell command" as a control the agent cannot influence.

If the agent runs under the `openshell-policy` quickstart from Anthropic's claude-quickstarts repository, the README tells her not to count it that way. In that setup for Claude Managed Agents on NVIDIA OpenShell, the agent can read its own session token, and one of the base policy's four session-pinned routes posts events to the agent's own session. The README notes that the public docs do not say which event types a session token may post.

Because of that gap, a permission policy such as `always_ask` on a tool that runs in the sandbox should not be treated as a control independent of the agent. Grace removes it from her list of independent controls.